`"system": None` combined with a `model` value, inside an `agent_with_overrides` dictionary, gives one Claude Managed Agents (beta) session a different model and no system prompt. In the Python SDK:

```python
override_session = client.beta.sessions.create(
    agent={
        "type": "agent_with_overrides",
        "id": agent.id,
        "model": {"id": "claude-sonnet-5-6"},
        "system": None,
    },
    environment_id=environment.id,
)
print(f"Model: {override_session.agent.model.id}")
print(f"System: {override_session.agent.system}")
```

The two printed attributes come from the resolved configuration in the response. Because `version` is omitted, the agent's latest version is the base, and fields not mentioned are inherited from it.